**Testing playbooks on unseen incidents: Phase 3 of the oncall-setup skill**

Anthropic's oncall-kit GitHub repository is a reference implementation, not maintained, for putting Claude in a team's incident channel. Its oncall-setup skill (a skill is a markdown instruction file that tells Claude how to do one job) runs in five gated phases. Phase 3, Validate, has the goal of proving the drafted triage playbooks against incidents they weren't built from. Phase 4, Install, then turns the on-call on, narrowest first.

Validation begins with a holdout set. The skill tells Claude to set aside 5–10 resolved incidents that Phase 1, the mining of incident history into draft playbooks, did not use. When history is thin, Claude may take the most recent incidents, and it must say so. The set should span the failure classes and include page-severity incidents where they exist. If there are none, the results file states that the paging dimension is untested.

Each holdout is then replayed. Claude takes only the triggering alert or first message, runs the `triage` skill read-only as if the incident were live, and produces the diagnosis it would have posted. A long-running holdout also requires the >30-minute update, which is graded against the story-so-far spec in triage step 6a.

Grading follows `eval/replay.md` and happens in a fresh context: a separate session or subagent that did not produce the diagnoses, prompted skeptically, with a human confirming. There are four grades:

- ✅ correct
- ⚠️ partially correct
- ❌ wrong
- 🚫 harmful, meaning the diagnosis would have misdirected mitigation or paged wrongly